Lucía spent an afternoon customizing the status line of her Claude Code session and the file list that appears when she types `@`. On her new employer's laptop she copied both entries into `~/.claude/settings.json`. Neither works, and no error appears.

The employer's managed settings, the configuration an organization deploys, set `allowManagedHooksOnly` to `true`. Besides restricting hooks, that value makes Claude Code read two keys from managed settings only: `statusLine`, for a custom status line, and `fileSuggestion`, for a custom file suggestion command.

Claude Code skips her values without warning. When managed settings don't define `statusLine`, the status line is disabled. When they don't define `fileSuggestion`, `@` autocomplete falls back to the built-in file suggestion. Moving the entries to a project or local file won't help Lucía, so she asks the administrator to add them to managed settings.